**`updated_at` on a `BetaPlugin` object**

`updated_at` is an RFC 3339 date-time on the `BetaPlugin` object returned by the Plugins API, which is limited to Claude Enterprise organizations. It moves when the served version (the one claude.ai serves to members) changes, and that includes pinning an unpinned Plugin to the version it already serves. It normally moves on a new version as well. Changing the Plugin's installation settings or its shares leaves `updated_at` untouched.

```json
"updated_at": "2026-03-14T09:26:53.589793Z"
```